**Tool parameters that arrive late or one by one**

In a streamed Claude API response, a tool call's input might stay empty until the call ends and then appear complete. It might also fill in gradually, with each parameter following the previous one. Either pattern is valid for strict tool inputs, meaning the inputs of tools defined with `strict: true` so that they are validated against the tool's schema. A progress display built on these streams can't count on seeing parameters before the call finishes.